The admin panel of a recipe-planning service shows what its Claude Managed Agents assistant has saved, laid out like a file browser. The rendering code assumes that every row has a size, and it breaks on rows that carry only a path.

The saved files are memories in a memory store, the persistent collection of small text documents that Managed Agents sessions can mount (public beta). In the Python SDK, `client.beta.memory_stores.memories.list(store.id, ...)` returns two kinds of entries:

- A `Memory`, with `type: "memory"`, is one text file.
- A `MemoryPrefix`, with `type: "memory_prefix"`, has just a `path`. It is a directory-like node that appears when listing hierarchically.

The rows that broke the panel are `MemoryPrefix` entries. They map naturally to folders in the browser, while `Memory` entries map to files, so the panel should check `type` before reading any field other than `path`.